**Pressing retry makes the upgrade slower**

A film festival's submission-screening agents have years of records. The upgrade timed out, the operator immediately ran it again, and it timed out once more.

In self-hosted Claude Managed Agents on Kubernetes, the migration (the database schema change that runs before the servers start) is safe to repeat, but timing counts. Its Job continues after Helm times out, and a new `helm upgrade` restarts any index build that hadn't finished. Inspect the Job first:

```bash
server=$(kubectl -n cma-server get deployment -l anthropic.com/role=server -o jsonpath='{.items[*].metadata.name}')
kubectl -n cma-server logs job/$server-migrate
kubectl -n cma-server get job $server-migrate
```

A log with no problems suggests that a large database may simply need longer. Let the Job finish, and run `helm upgrade` only after that.